**A teammate mentioned that the model our Claude Platform on AWS integration uses could get retired someday. Does that really happen, and how would I know what to switch to?**

It does happen, and it's routine. As safer and more capable Claude models launch, Anthropic regularly retires older ones.

You don't have to guess at a successor. Anthropic publishes all of its API deprecations, along with recommended replacements, on its Model deprecations page at `https://platform.claude.com/docs/en/about-claude/model-deprecations`. Check that page for the model your integration calls and note the replacement it recommends. Newer models tend to be reachable quickly: Claude Platform on AWS, which Anthropic operates, typically offers same-day access to new models and features, subject to the platform's feature limitations.